**Q: Some of my Zoom meeting UUIDs have slashes in them. One pass of `encodeURIComponent` should be enough before I drop them into a Reports API URL, shouldn't it?**

It takes two passes. According to the "Minutes Calculation for Billing" guide in the partner-built Zoom plugin (anthropics/knowledge-work-plugins), a meeting UUID that contains `/` or `//` must be double-encoded before it goes into the URL. Its `getMeetingUsage(meetingId)` function checks for a slash, applies `encodeURIComponent` twice when it finds one, and passes any other ID through unchanged. The result is then used in the `/report/meetings/{id}` and `/report/meetings/{id}/participants` paths.

```javascript
// Note: Double-encode UUID if it contains / or //
const encodedId = meetingId.includes('/') 
  ? encodeURIComponent(encodeURIComponent(meetingId))
  : meetingId;
```